**How do I ask for approval before a delete runs?**

*My cleanup agent runs tools eagerly while streaming (Anthropic Python SDK tool runner). Listing files right away is great, but I'd really like a yes or no before `delete_file` fires.*

Watch for the `content_block_start` event of a `tool_use` block named `delete_file`, and defer it. After the stream ends, check the held calls:

```python
runner = client.beta.messages.tool_runner(
    max_tokens=1024,
    model="claude-sonnet-5-6",
    tools=[list_files, delete_file],
    messages=[{"role": "user", "content": "Clean up the log files in /tmp/demo."}],
    stream=True,
    run_tools_eagerly=True,
)
for stream in runner:
    for event in stream:
        if event.type == "content_block_start" and event.content_block.type == "tool_use":
            if event.content_block.name == "delete_file":
                runner.defer_tool_call(event.content_block)

    held = runner.deferred_tool_calls
    if held and not confirm(held):
        break
```

`list_files` and `delete_file` are your `@beta_tool` functions, and `confirm` is your approval function. On a refusal, `break` leaves the loop without running the held call. The runner isn't ended by `break`, though: `runner.until_done()` resumes it and can run the call, while `runner.close()` stops it.